# How to filter chat project analytics by project, group or user

This procedure narrows the results of Get Chat Project Usage, the beta Claude API endpoint at `GET /v1/organizations/analytics/apps/chat/projects`. It needs a Claude Enterprise plan and an API key with the `read:analytics` scope.

1. **Pick a dimension.** The `filter[]` parameter supports `project_id`, `rbac_group_id` and `user_id`. Any other dimension returns 400.

2. **Write each filter as `dimension:value`.** A project is given by its tagged id (`claude_proj_...`) and a member by a tagged user id (`user_...`). An RBAC group can be given in two forms: the tagged id (`rbac_group_...`), which is the spelling that responses and the spend-limits API emit, or a bare group UUID.

3. **Repeat the parameter to combine conditions.** Values within one dimension are joined with OR, and different dimensions are joined with AND. A request holds at most 100 entries. This call asks for either of two projects, limited to users of one group:

```bash
curl -G https://api.anthropic.com/v1/organizations/analytics/apps/chat/projects \
    -H 'anthropic-version: 2026-10-21' \
    -H "Authorization: Bearer $ANTHROPIC_API_KEY" \
    --data-urlencode "date=2026-03-10" \
    --data-urlencode "filter[]=project_id:$PROJECT_A" \
    --data-urlencode "filter[]=project_id:$PROJECT_B" \
    --data-urlencode "filter[]=rbac_group_id:$GROUP_ID"
```

4. **Read group filters by time of usage.** The `rbac_group_id` filter matches users who held the group at any point during each covered UTC day.

5. **Drop the sort parameters when filtering by group or user.** With a filter on `rbac_group_id` or `user_id`, or with any `group_by[]` breakdown, sending `order_by`, or `order` on its own, returns 400. In other requests, `order_by` accepts only `project_id`, its default, and `order` takes `asc` (the default for that column) or `desc`.